A new hire can begin using Claude Cowork at adoption Level 2, not at Level 0 chat, by installing the department's plugin on the first day. Anthropic says such hires receive encoded workflows before developing bad habits, which lifts the floor for everyone on the team. This depends on the department having a curated and maintained bundle of skills, subagents and connectors that sets how it works with Claude, a stage that "Deploying Claude across your organization" calls Level 4.